An IT manager has team-specific model ids in Claude apps gateway, each mapped to a team's Amazon Bedrock application inference profile. So far he has only asked people in chat to use their own team's id, and he wants a rule that holds without reminders.

Policies under `managed.policies` in `gateway.yaml` tie a group from the identity provider (IdP) to a list of model ids:

```yaml
managed:
  policies:
    - match: {groups: [team-platform]}
      cli: {availableModels: [platform-claude-opus-4-8], enforceAvailableModels: true}
    - match: {}
      cli: {availableModels: [claude-opus-4-8, claude-sonnet-4-6], enforceAvailableModels: true}
```

Members of `team-platform` are limited to `platform-claude-opus-4-8`, and the gateway enforces `availableModels` on every request. He adds one such entry per team and keeps the `match: {}` catch-all last, since without it an unmatched developer gets the whole catalog. Pinned developers must start Claude Code with their team's id, such as `--model platform-claude-opus-4-8`.